`anthropic_beta_claude_tag_slack_channel` and `anthropic_beta_claude_tag_slack_workspace` both hold Claude Tag settings in Terraform, but they take different identifiers. The channel resource, which handles a channel's setup, settings and removal, takes Slack's own workspace and channel IDs in `slack`. The workspace resource, which handles a Slack workspace's settings, takes the Claude Tag ID beginning with `slws_` in `id`. On the data source for one channel or workspace, `find_one_by` finds the `slch_` or `slws_` ID from Slack's IDs. The underlying API is in beta for Claude Enterprise organizations only.